**Process and thread limit sizing for Claude Code self-hosted runners**

A process and thread limit bounds how many processes and threads the Claude Code sessions under it can create together. To size one for self-hosted runners, measure what a single session needs and multiply by the number of sessions that share the limit, then leave room above the result. Four sessions that each peak at 300 processes and threads need 1,200, and a limit of 2,400 accommodates builds that need twice as much. Self-hosted environments, which run cloud sessions inside your network, are in public beta on Team and Enterprise plans.